Fatima analyses sales data for a furniture retailer and uses Claude Max. She already has usage credits turned on, which pay for use past her plan's limits. She has decided to prepay at the lower price and has been searching her inbox for a promo code to enter.

She can stop searching, because the discount on a Claude usage bundle is applied automatically at checkout. A usage bundle is a discounted pre-purchase of usage credits, available on Pro, Max, Ultra and Team plans. Once usage credits are enabled, buying one takes four steps:

1. Go to Settings > Usage (claude.ai/settings/usage).
2. Click "Buy usage."
3. Select a bundle size.
4. Confirm the purchase.

The sizes are $50, $250 and $1000. Fatima should check her selection before confirming, as bundle purchases are non-refundable.